A project pinned to an Anthropic SDK release older than August 26, 2026 needs an upgrade before it can manage its organization through SDK calls. Admin API support is present in releases from that date forward, in all SDK languages, and it sits in the beta namespace of the client. Terminal users reach the same API through the `ant` CLI. The two names to look for:

```text
client.beta.organization    (SDKs)
ant beta:organization       (ant CLI)
```